**Testing sessions while a release upgrade is half done**

Hold off on verifying a `v1beta1` sandbox migration on GKE if your upgrade of self-hosted Claude Managed Agents is only partly complete. Any sandbox chart that wasn't switched or reinstalled still needs the upgrade's `helm upgrade`, which belongs to the part named "Start the new release". Once that part is finished, try a command in a new session and in an older one. Should either fail, the next step is the dispatcher's log, printed by `kubectl -n cma logs deployment/cma-dispatcher`.